**Two `getBaseUrl()` calls stopped compiling, on two different backend classes**

*After upgrading the Claude Java SDK from v2, the compiler flags one call on an `AnthropicBackend` and another on a `FoundryBackend`. Same fix for both?*

Yes. The Claude API Java SDK release for API version `2026-10-21` removes `getBaseUrl()` from both classes, and `baseUrl()` is what you call on each:

```java
// Before
backend.getBaseUrl();

// After
backend.baseUrl();
```

For `AnthropicBackend`, the result is the same value that `getBaseUrl()` returned, so editing the method name finishes the job. For `FoundryBackend`, check how you use the result: `baseUrl()` returns the URL that requests go to, either the base URL you set or the one built from the resource, and it ends in `/anthropic`.